Kenji wants every commit that Claude makes to pass through his own wrapper script. He names the script `git`, bundles it in his Claude Code plugin, and finds that Claude still runs the ordinary `git`.

This is how plugin executables are ordered. Files in a plugin's root `bin/` directory are added to the `PATH` of the Bash tool's shell while the plugin is enabled, but those directories come after the user's own `PATH` entries. The system's `git` is found first, so a plugin can't shadow `git`, `ls`, or another system command.

Kenji can give the wrapper a name that no system command uses, such as `bin/team-commit`, make it executable with `chmod +x bin/team-commit`, and ask Claude to run `team-commit`. Claude can then call it as a bare command.